Sorting a large stream of support tickets into categories is simple work repeated many times, so speed and price matter. The current Claude model that leads on both is Claude Haiku 5.5, which is why it suits ticket routing. A developer selects it in the Claude API with the ID `claude-haiku-5-5` and can use the `low` effort setting, at which it handles high-volume tasks such as classification.